**`down -t 0` on a Docker Compose tunnel install**

`docker compose down -t 0` stops the tunnel stack of a compromised Claude Enterprise MCP tunnel on Docker Compose. It runs in the install's deployment directory, cuts open calls, and is used as soon as the Owner has archived the tunnel, never earlier. Each other project from that directory is stopped by name with the second form:

```bash
docker compose down -t 0
docker compose -p <name> down -t 0
```